**Delete chat, Delete file, Delete project document, and Delete project**

These four Compliance API endpoints remove claude.ai chats, files, project documents, and projects for Claude Enterprise organizations:

- Delete chat removes a chat, its messages, and any files attached to those messages.
- Delete file handles chat files and project files alike.
- Delete project document removes a single project document by ID.
- Delete project removes an entire project.